An online bookshop runs customer-support agents on its own self-hosted Claude Managed Agents server. The developer in charge wants a message in the team inbox whenever something risky turns up, and he is sketching a script to watch for trouble.

Risk detection on a self-hosted Claude Managed Agents server already sends that kind of message. It emails in two situations: when its daily check finds new high-risk sessions, and when it pauses an agent. Those two events cover what the developer wants to hear about.

To make the messages go out, he connects the server to an SMTP server, the outgoing mail server that relays them. He does this once, on the server itself. The order matters: email is set up first, and risk detection is turned on for the agents afterward.